Mei switches tools all day: terminal in the morning, VS Code for editing, the desktop app for longer tasks. She installed a Claude Code plugin in the terminal and was pleased to find it in VS Code. Then she opened claude.ai/code in her browser and it was gone.

Both outcomes are expected. She installed at user scope, which enables a plugin for her in every project on that computer. The terminal, the desktop app's local sessions, and the VS Code extension read the same settings files, so a user-scope install made in any one of them is available in the other two on that computer. No second install is needed there.

Cloud sessions are different. A cloud session, the browser one at claude.ai/code included, doesn't load the plugins in her local settings.